An engineer building an internal audit viewer keeps seeing transcript lines that did not come from the session's own conversation, and she has been guessing their origin from the first line of text. Anthropic's Compliance API gives a structured answer. On `GET /v1/compliance/apps/sessions/remote/{claude_remote_session_id}/messages`, each entry has a `delivery` field, which is the attribution for a message the session received outside its own turns.

The field is null or one of four objects, told apart by `type`: `poll_event` (PollEvent), `session_notice` (SessionNotice), `queued_notification` (QueuedNotification) or `unknown`. The last means a message delivered in a way this API version does not describe yet. She should branch on `delivery.type` instead of the first text line, which is written for human readers. More types may be added, so an unrecognized `type` should be treated as `unknown`.